A developer who has finished a set of changes and wants them written up for review can hand that job to Claude Code. To steer the result, first have Claude sum up what changed, next tell it to open the pull request (PR), and finally ask for a richer description:

```text
summarize the changes I've made to the authentication module
```

```text
create a pr
```

```text
enhance the PR description with more context about the security improvements
```

Someone who wants fewer steps can simply say "create a pr for my changes". Before submission, read what Claude produced and have it point out possible risks or other considerations.